A researcher's homemade Claude Code mod copies each stored conversation row to a notes file. On her company laptop, the file lacks compaction summaries and reminder messages.

A mod is a plugin that runs code inside Claude Code, and hers hooks `session.append`. Such a hook can be filtered by `door`, the kind of stored row. The laptop has managed settings, so the built-in guard `sec-default@builtin` loads, and by default a user's hooks on these don't run:

- `session.append{door=attachment}`: messages Claude Code adds for Claude
- `session.append{door=hook-context}`: context from a settings hook
- `session.append{door=compaction}`: a compaction's summary and boundary

Dropping the filter doesn't help. By default those rows don't reach a user's `session.append` hook with no `door` filter either, and `/plugin` shows no note in that case, so the gap is silent.